**To let my lead agent hand a whole independent change to a peer of equal ability, I figured I'd have to create a duplicate agent in Claude Managed Agents. Correct?**

A duplicate isn't needed. Add `{"type": "self"}` to `subagents.predefined_agents`, right beside the IDs of your specialist agents, and the lead can spawn a copy of itself. In a Managed Agents (beta) multiagent session, that copy works in its own thread, a separate conversation on the shared filesystem, and can own one independent code change. The `subagents` block of the Python `multiagent` argument, with `reviewer` and `test_writer` as previously created agents:

```python
"subagents": {"type": "enabled",
              "predefined_agents": [reviewer.id, test_writer.id, {"type": "self"}],
              "inline_agents": {"type": "disabled"}}
```

The `self` entry is listed under the lead's own name, so use the lead's `description` to explain the copy's purpose, for example "A copy can be spawned to own one independent change." Don't name any agent `self`.